**Q: We capped our agent at 20 strict tools because of the API limit. Does that cap still hold on Claude Sonnet 5.6?**

No. A single Claude API request to Claude Sonnet 5.6 can include 256 strict tools, meaning tools marked `strict: true`. The figure of 20 belongs to Claude 5.5 and earlier models. Claude Sonnet 5.6 also isn't subject to the limits those models place on optional parameters and union-type parameters.

Only the complexity limits changed in your favor. The remaining JSON Schema limitations are still in force on Claude Sonnet 5.6: strict tool use supports a subset of JSON Schema, and most keywords from outside JSON Schema return a 400 error. Also, set `strict: true` only on the tools that need it.